While filling in the Notion connect form in Claude Tag, an admin may see a selected box offering to include a plugin. It should stay selected, since it adds the Notion plugin that tells Claude how to call Notion's API. When no such box appears, the place to add the Notion plugin is the Skills and plugins tab in the Claude Tag settings.